**Where does Cowork save project data: on my laptop or in my account?**

That depends on where the session runs. On Team and Enterprise plans, Claude Cowork sessions are either local, with Claude's work running on your computer, or in the cloud, with tasks running on Anthropic's infrastructure. For local sessions, project data is stored on your own computer. For sessions in the cloud, projects are saved with your Claude account. A project here means a Cowork workspace that groups tasks with their own files, links, instructions, and memory.